# Code review: MCP server configuration for Claude Code and the Agent SDK

The pull request adds MCP (Model Context Protocol) servers in two places: a project `.mcp.json` for Claude Code, and `McpServerConfig` values passed to the Agent SDK's `setMcpServers()` method.

**Comment 1, `.mcp.json` layout.** Submitted:

```json
{
  "notes": { "command": "notes-server" }
}
```

The server is at the root of the file, so Claude Code will answer an add with `Can't add to .mcp.json: it lists servers at the top level`. Nest it under `mcpServers`, as the project-scope format does:

```json
{
  "mcpServers": {
    "notes": { "command": "notes-server" }
  }
}
```

Since a script generates this file, keep it a regular file of at most 2097152 bytes. Otherwise Claude Code reports `Can't read .mcp.json: it isn't a regular file or is larger than 2097152 bytes`.

**Comment 2, `McpServerConfig` values.** Submitted:

```json
{ "command": "", "args": "--verbose" }
```

```json
{ "url": "https://example.com/mcp" }
```

`setMcpServers()` validates each config. The first value has two faults, matching `"command" must be a non-empty string` and `"args" must be an array of strings`. The second has a URL and no type, matching `A "url" needs "type": "http" or "sse"`. The method's other messages are `A remote server needs a "url" string` and `Unsupported "type"`. Suggested:

```json
{ "command": "notes-server", "args": ["--verbose"] }
```

```json
{ "type": "http", "url": "https://example.com/mcp" }
```

**Comment 3, the server's SDK version.** The remote server is written in Java, so please confirm which Java MCP SDK it uses. One built on 0.17.0 or older can reject Claude Code's elicitation capability, reported as `This server (Java MCP SDK 0.17.0 or older) rejected Claude Code's elicitation capability`.